**Your library or Artifacts: which sidebar row Claude shows**

Claude's sidebar can show one of two rows, depending on the plan and the platform. The split dates from December 14, 2026, when the Claude changelog announced that the Artifacts row had become Your library for Free, Pro, Max, and Ultra users on the web and Claude Desktop. Your library combines chats and artifacts, giving users one location from which to return to older chats and to their artifacts.

| Plan | Web | Claude Desktop | Mobile apps |
|---|---|---|---|
| Free | Your library | Your library | Artifacts |
| Pro | Your library | Your library | Artifacts |
| Max | Your library | Your library | Artifacts |
| Ultra | Your library | Your library | Artifacts |
| Team | Artifacts | Artifacts | Artifacts |
| Enterprise | Artifacts | Artifacts | Artifacts |

Two conditions must both hold for Your library to appear. The plan has to be one of the four individual plans, and Claude has to be running on the web or in Claude Desktop.

A Max subscriber shows how the platform condition works: in Claude Desktop that person has Your library, while in a mobile app the same person has the Artifacts row. A Team plan member shows the plan condition, since Team keeps the Artifacts row even on the web. Enterprise is treated the same way as Team. Price is not the dividing line among individual plans, because Free is included alongside Pro, Max, and Ultra.